Sentry errors, Datadog alerts, support requests and customer bug reports interrupt triage channels constantly and make the signal hard to separate from the noise. Sorting through them tends to be the first job teams give Claude, and with Claude acting as first responder in Slack, the initial pass is often complete before the on-call engineer has opened a laptop. Both claims come from Anthropic's November 2026 Claude Tag guide for startups.